An API error can arrive after a streamed Claude response is already under way and some events have been read. Rust code that handles this case with the Claude API Rust SDK looks for the `Event` variant of `anthropic::StreamError`, written in full as `anthropic::StreamError::Event`, and can call `kind()` on it. Started streams are not retried by the SDK, so the application decides what happens next.